**Does claude-tag-oncall's ingress/egress spec ship the queries too, or just the layout?**

Just the picture. The ingress/egress graph spec in the claude-tag-oncall charts reference fixes how traffic in and out at a boundary is drawn, and it leaves the queries to the responder's own tools. It names three examples of where the data can come from: the cloud provider's quota and flow metrics, the proxy's byte counters, and the load balancer's logs. This matches the scope of the whole file, which covers chart shapes only and takes its data from whatever the session can read.